Someone who wants to generate a test plan, configure a test, launch it, and then retrieve the results can do each step by writing in natural language in an AI chat interface. The Claude marketplace plugin described as offering this sequence is UserTesting, which links the UserTesting service to an AI workflow so that this work does not require leaving one's tools.